Whether a question allows one answer or several depends on whether its options can be combined. A user might want any mix of logging, metrics, alerts and backups, so that question suits multiple selection. A project can use only one database engine, so this example is marked as bad use:

```markdown
Question: "Which database engine?"
multiSelect: true  // ❌ Should be single-select
```

The setting is `multiSelect` on AskUserQuestion, the tool that Claude Code slash commands use to prompt users. The contrast comes from the Multi-Select Guidelines in `interactive-commands.md`, in the plugin-dev plugin's command-development skill (anthropics/claude-plugins-official).